**I'm new to this. Why does the Claude Enterprise MCP tunnel setup talk about certificates, and do I have to make them by hand?**

The tunnel stack includes a proxy called `mcp-proxy`, and that proxy needs a server certificate. The certificate must come from a certificate authority (CA) that the tunnel trusts.

You don't necessarily have to make them yourself. The stack's setup component can create both the CA and the server certificate, and then add the CA to the tunnel. It does this through the tunnel certificate API, which is in beta, using a setup token that an Owner creates in claude.ai. You can also bring your own CA or your own server certificate, so decide early and tell the Owner whether you need a setup token.